While filling in the config for Claude Gateway, a platform engineer named Hana hits a field asking for the gateway's address. Nothing has been deployed yet, so she does not know what address to type.

The Claude Gateway Terraform (Cloud Run) example in the anthropics/claude-code repository settles this with two rounds. In `gateway.yaml`, `public_url` is left at its placeholder for the first apply. Afterwards it is set either to the service's `run.app` URL, which Terraform reports as the `service_url` output, or to the hostname of the user's own load balancer. Then the user re-applies.

```bash
terraform output service_url
# put that value (or the LB hostname) in public_url in ../gateway.yaml
terraform apply
```

Hana has no load balancer in front of the service, so she copies the `run.app` URL from the output into `public_url` and runs the apply a second time.